**Replacing a hand-kept list of connected tools**

Priya runs IT at a logistics firm on Claude Enterprise and tracks in a spreadsheet which outside tools staff can reach from Claude. The sheet is always stale. The List Connectors endpoint of the Connectors API, a beta for Claude Enterprise organizations only, gives her the live inventory. A Connector is a remote MCP server the organization has added for its members.

```bash
curl https://api.anthropic.com/v1/organizations/connectors \
    -H 'anthropic-version: 2026-10-21' \
    -H 'anthropic-beta: ce-connectors-2026-09-16' \
    -H "Authorization: Bearer $ANTHROPIC_API_KEY"
```

Results arrive with the most recently added connector first, so last week's additions sit at the top. Two things in her spreadsheet will not appear. A connector that has been removed is not listed at all. And what each RBAC Role grants for a connector is not part of this response; Priya gets that from the separate List Connector RBAC Roles endpoint.